Three tiers of a translation-review product each use a different Claude model, and the team wants all three agents to follow the same packaged style guide. They need to confirm that every model choice can use it.

Skills in Claude Managed Agents (beta, header `managed-agents-2026-04-01`) are reusable, filesystem-based resources that give an agent domain expertise. They support these models:

- Fable and Mythos: `claude-fable-5-2`, `claude-mythos-5-2`, `claude-fable-5-1`, `claude-mythos-5-1`, `claude-fable-5`, `claude-mythos-5`, `claude-mythos-preview`
- Opus: `claude-opus-5-6`, `claude-opus-5-5`, `claude-opus-5`, `claude-opus-4-8`, `claude-opus-4-7`, `claude-opus-4-6`, `claude-opus-4-5-20251101`
- Sonnet: `claude-sonnet-5-6`, `claude-sonnet-5-5`, `claude-sonnet-5`, `claude-sonnet-4-6`
- Haiku: `claude-haiku-5-5`, `claude-haiku-4-5-20251001`

A lineup of `claude-haiku-5-5`, `claude-sonnet-5-6` and `claude-opus-5-6` fits, because all three IDs appear on the supported list.